`idle`, `rescheduling` and `terminated` are the Claude Managed Agents session statuses that add nothing to the runtime charge, which accrues only during `running`. A session is `idle` when it waits for your next message or for a tool confirmation. One case needs care: a session that uses async tools stays `running` as long as other work continues, even when one tool call is waiting for your answer, so runtime keeps accruing then.